**`MessageAccumulator` with structured outputs**

`MessageAccumulator` in the Claude Java SDK collects the JSON strings that arrive in stream events during a streamed structured outputs response. The full response has to be accumulated before the JSON can be deserialized. After accumulation, `MessageAccumulator.message(Class<T>)` converts the accumulated `Message` into a `StructuredMessage`, and the `StructuredMessage` automatically deserializes the JSON into the Java class you specified.